**How to take a feature from idea to review with Superpowers**

The Superpowers plugin for Claude Code provides skills for structured software development, and a user invokes them with slash commands, which are commands that begin with a forward slash. The steps below follow the order that the plugin's marketplace listing implies, with requirements ahead of coding and tests ahead of implementation.

**Step 1: Settle the requirements.** Before any code is written, run:

```
/brainstorming
```

This skill explores requirements and design ahead of implementation. The sessions are Socratic, and their purpose is to refine the requirements before coding begins.

**Step 2: Run the implementation plan.** When there is a plan to carry out, use:

```
/execute-plan
```

The command runs implementation plans in batches, with review checkpoints.

**Step 3: Let the tests fail first.** For test-driven development (TDD), Superpowers enforces "red-green-refactor" cycles. The condition to respect is that a test has to fail before the implementation is written.

**Step 4: Have the work evaluated.** Superpowers includes a code-reviewer agent. It assesses an implementation against three references: plans, coding standards and architectural principles. An implementation produced from a plan can therefore be compared with that plan, and also measured against standards for the code and principles for its architecture.